Some end customers may not be eligible for the zero data retention (ZDR) you offer, and a Google Cloud project that serves them needs attention first: check how to keep ZDR off it before you link it, as you can't unlink a project yourself. Next, link each project that will send user profile IDs to the organization creating those profiles, and report the linked projects to your Anthropic account team. This order applies to Claude Models on Google Cloud (Google managed).